**Q: Our Claude Desktop managed MCP server uses a single-tenant Entra app, and we're on GCC High. I put our tenant GUID in Tenant ID like the commercial folks do, yes?**

No. A GCC High or DoD tenant leaves **Tenant ID** empty and enters the tenant's issuer in **Authorization server** instead:

```json
["https://login.microsoftonline.us/<tenant-id>/v2.0"]
```

For other single-tenant Microsoft Entra apps, **Tenant ID** takes your Directory (tenant) ID, and setting it makes **Scope** required as well. All of these fields show up in the Enterprise Admin Console after you set the server's **OAuth** menu to **Bring your own client**.